**Kickoff memo: who does what in the Enterprise Frontier Safeguards setup**

To the platform team: these are the assignments for setting up Enterprise Frontier Safeguards (EFS, in beta) on Claude Platform on AWS. The work happens in the Claude Console, which is opened from the AWS Console, and it runs in three parts: adding cloud resources (storage buckets and encryption keys), turning EFS on for a workspace, and checking the setup. Nobody starts until the plan is agreed, because some choices can't be undone.

*Cloud admin.* Pick the cloud account and region for the Amazon S3 bucket before setup begins; Anthropic recommends `us-east-1`. Find out whether our AWS organization blocks outside accounts with resource control policies (RCPs), and if it does, request an exception for Anthropic's AWS account early. Your main task is to run the setup file from the Claude Console, which creates the bucket and a key and gives Anthropic access.

*Organization Admin.* You connect the bucket, turn on EFS for each workspace, and attach any key, all in the Claude Console. Three things must be in place first: the Admin role in the Claude Console, EFS access for the organization, and IAM permissions for your IAM principal. To get the role, open the **Claude Platform on AWS** service page in the AWS Console, select **Admin**, and click **Sign in**. Do that before following any Claude Console link, since a link opens in whichever Anthropic organization your browser is signed in to.

*Reviewers.* Your job continues after setup. Keeping the data in our own bucket (customer-owned storage) needs Anthropic Human Review switched off, which means people inside our organization must review Safety Cases.